**Tracing an action back to one Claude Code session**

To tie an action to the particular session that performed it, an audit record needs more than the name of the session's creator. When your service trades a session token from a Claude Code self-hosted environment for internal credentials, store the session's ID and the token's unique identifier together with the creator identity. In the JWT from `CLAUDE_CODE_SESSION_ACCESS_TOKEN`, those two claims are `ccr:session_id` and `jti`. Self-hosted environments are a Team and Enterprise plan feature in public beta.